**Prompt caching in the Claude API is text-only, right? My requests are mostly images and tool calls.**

It isn't limited to text blocks. A cache breakpoint, the `cache_control` field that marks where cached content ends, can also be added to:

- System prompts
- Tool definitions
- Image blocks
- Tool use and tool result blocks

The breakpoint field is set like this:

```json
"cache_control": {"type": "ephemeral"}
```

Claude caches the processing work up to and including the marked block, so a breakpoint on an image block or a tool result block also covers what comes before it in the request. A follow-up request reuses that work only if the content through the breakpoint is identical.